Eleven fields describe a spend limit increase request in the Claude API's approve response. `type` (default `"spend_limit_increase_request"`) and `id` identify it. `actor` names the submitter, and `created_at` holds a date-time string. `resolution`, `resolved_at` and `resolved_by` cover how it was resolved and by whom, with `status` giving its state. `period`, `spend_limit` and `spend_summary` carry the spending details. The object containing all of these is `IncreaseRequestApproveResponse`.